A developer building a recipe-planning assistant adds an "undo my last request" button. It rewinds the session to an earlier message, but he worries that the rewind could throw away more than the one exchange the user wanted gone.

The TypeScript Agent SDK option `resumeDropsTurn` guards against this. It is used together with `resumeSessionAt`, which resumes a session at a specific message UUID, and it holds the prompt UUID of the turn that the truncating resume intends to discard. If the discarded range contains anything not attributable to that turn, such as absorbed queued messages or task notifications, Claude Code refuses the resume. The rejection message names the `--resume-drops-turn` flag.

```typescript
options: {
  resume: savedSessionId,
  resumeSessionAt: keepMessageUuid,
  resumeDropsTurn: undonePromptUuid,
}
```

The option requires Claude Code v2.1.223 or later. Only Agent SDK resumes and print-mode resumes read this pair of options.